**One line to look for in a home-built login server**

A contractor wrote a small OAuth authorization server for a client's MCP server and typed its metadata JSON by hand. Before testing it as a custom connector in Claude, he wants to know whether he left out anything Claude looks for.

One item to confirm is the code challenge method. The authorization server metadata for a Claude MCP connector should advertise `S256` in this field:

```json
"code_challenge_methods_supported": ["S256"]
```

He checks for it in the document his server returns at `/.well-known/oauth-authorization-server` or `/.well-known/openid-configuration`; only one of those two endpoints is needed, and it should return `200` with valid JSON. This line is expected in addition to a way of handling client credentials, which is a `registration_endpoint`, `"client_id_metadata_document_supported": true`, or pre-registered credentials.